Late in a batch, an agent translating Carlos's warehouse-scanner firmware meets a case that no written rule covers. Carlos is away from his desk, and he does not want dozens of files to sit waiting on one question.

The UNKNOWN rule in the Claude Code Migration Kit's `templates/RULEBOOK.md` handles this. It applies when neither the table of canonical mappings nor the inventory, the per-site lookup at `migration/inventory.tsv`, decides a case. The agent translates to the most conservative representation the target language offers, marks the spot `TODO(port):` with the open question, and keeps moving. The template states the principle directly: "UNKNOWN is an answer; a stalled batch is not." When Carlos returns, the batch has continued, and a search for `TODO(port):` shows him the question that was left open.